A tenant in Claude for Government may want its organizations to see the plugin list without being able to change it. Making the list read-only for organizations is done by locking it, which is an action for a tenant administrator. The lock is found in the admin portal on the **Plugins** card, under **Advanced: raw configuration**.